A small agency builds a fitness app and a museum audio guide, each in its own Claude Console workspace. The lead developer signed in from her terminal for the fitness app and now can't see anything belonging to the museum project.

A token issued by `ant auth login`, the interactive sign-in of the `ant` CLI, is scoped to at most one workspace. To cover several, she signs in to each under a separate named profile, which is where the CLI stores a sign-in.

```bash
ant auth login --profile other-ws
ant profile activate default
```

During the first command she picks the museum workspace in the browser, or adds `--workspace-id` to skip the picker. That sign-in also makes `other-ws` the active profile, the one used by commands that name none. The second command returns her to her everyday `default` profile.